**Porting a tool-calling loop to Claude with the OpenAI SDK. Which pieces work as is, and which one might bite?**

The loop's plumbing carries over. In Claude's OpenAI SDK compatibility layer, `parallel_tool_calls` is fully supported, as are `tool_calls` and `function_call` on `assistant` messages and `tool_call_id` on `tool` messages. You can send back the assistant's calls and attach results in the usual way. The field to watch is `tool_choice`, which is supported with limits. On some Claude models, forcing a call, either with `"required"` or by naming a specific function, returns a 400 error. Switch to `"auto"` on those models. If your loop tests several models, confirm each one before relying on a forced call.